**Q: What could disqualify the eval score we already have from serving as Arm 1?**

HTTP 400 errors from the preserved-thinking check during the runs that produced it. On Claude API models with preserved thinking, such as Claude Mythos 5.2 or Claude Opus 5.5, the API verifies that each replayed `thinking` block matches the `system` prompt, `tools` and messages that came before it. A harness that rewrites earlier turns either loses that reasoning (`drop_block`) or has the request fail (`error`). Arm 1 of the three-arm protocol reuses your existing score without a rerun, but it counts as a clean baseline only when those runs drew no 400s from this check. Look through the logs of those runs before comparing the fixed harness against that number.